**Q: Is it enough to tell the MCP server my protocol version on the first HTTP request, or does it go on all of them?**

All of them. In the Model Context Protocol (MCP) Streamable HTTP transport, revision 2026-07-28, every POST to the MCP endpoint (the server's single HTTP endpoint path) MUST include an `MCP-Protocol-Version` header. For a client speaking this revision, the line is:

```http
MCP-Protocol-Version: 2026-07-28
```

Since each JSON-RPC message from the client is a new POST, set the header in the code that builds every request. This revision also removed protocol-level sessions. Keep the header value identical to the `io.modelcontextprotocol/protocolVersion` field in the request body's `_meta`.